The configuration file of a cryptography-library review bot lists a fixed token allowance for reasoning next to each task type: small for style checks, large for protocol reviews. Those numbers were tuned by hand for an earlier Claude model, and the verified organization is now moving the bot to Claude Mythos 5.1.

The allowances come from extended thinking, the manual `budget_tokens` mode of earlier models. Claude Mythos 5.1 uses adaptive thinking, in which the model itself decides how much to think. It is always on, so the bot needs no on/off setting for it.

The control that remains is the effort parameter, which steers adaptive thinking and defaults to `high` for Claude Mythos 5.1 on the Claude API. The developer replaces the per-task token allowances with per-task effort settings. Access requires verification through Anthropic's verification programs.